The stream-first pattern in Claude Managed Agents (under `$client->beta` in the PHP SDK) fixes the order of two calls: the session's event stream is opened, and only then is the `user.message` event sent. The reason is that a stream delivers only those events that occur after it opens.

```php
$streamingClient = new GuzzleHttp\Client(['stream' => true]);

// 1. open
$stream = $client->beta->sessions->events->streamStream(
    $session->id,
    requestOptions: ['transporter' => $streamingClient],
);
// 2. send
$client->beta->sessions->events->send(
    $session->id,
    events: [['type' => 'user.message', 'content' => [['type' => 'text', 'text' => 'Review the auth module']]]],
);
```